**Removing or syncing one user's Zoom Phone call logs**

To delete one of a user's call logs in Zoom Phone, send DELETE to `/phone/users/{userId}/call_logs/{callLogId}`; the operation ID is `deleteCallLog`. Syncing that user's logs is a GET on `/phone/users/{userId}/call_logs/sync`, named `syncUserCallLogs`, and fetching them is a GET on `/phone/users/{userId}/call_logs`, named `phoneUserCallLogs`. The Zoom plugin's Phone reference in Anthropic's knowledge-work-plugins repository files these three per-user endpoints under the Call Logs tag.